Science-Society Connection is a 5-minute phase in the grades 9–12 science lessons of Anthropic's `k12-lesson-plan-creation` skill. The class explicitly discusses how the scientific understanding connects to a real-world decision, policy or ethical question. The skill says this "is not optional enrichment" and treats it as part of the vision that NGSS, its default science standards framework, holds for high school science. Students are required to reason from the science to the implication, and merely naming a "real-world connection" falls short.